Lukas pastes full paths from his laptop into every prompt for a multi-agent job, and he would rather the generated orchestration not contain them.

He is using a Claude Code dynamic workflow, in which Claude writes a script that spawns subagents, and those subagents work in the session's working directory. In the Python Agent SDK that directory is set with `cwd`, as in `ClaudeAgentOptions(cwd=str(WORKSPACE), ...)`, where `WORKSPACE` is the folder holding the files. The prompt then tells Claude that the directory is set and asks for relative paths. The Claude Cookbook example closes its prompt this way:

```text
The working directory is already set to the folder containing these files. Refer to
every file by relative path (e.g. investor_update.md, sources/monthly_sales.csv) in
the script and in agent prompts; do not embed absolute paths.
```

The instruction covers both the script and the prompts given to agents.